**`tab_id` defaults and input validation for browser members**

`tab_id` selects a tab in calls from Claude's browser use tool (`browser_toolset_20260801`), and where it is optional it defaults to the active tab. A call's `input` consists of exactly the parameters listed for that member tool. Input bounds and output conventions are stated to Claude but not enforced by the Claude API, so your executor (the code running the calls) must validate inputs and apply the conventions. For this `left_click` input, use the active tab and check the coordinates against your viewport:

```json
{ "target": { "type": "coordinate", "x": 420, "y": 310 } }
```